**Q: Is there a setting for what Claude Code does when a request gets flagged for safety? Separately, can subagent caching be tuned apart from my main chat?**

Each has its own key. `switchModelsOnFlag` governs the first case: when a safety classifier flags a request, this setting chooses whether Claude Code switches models automatically or pauses.

For caching, `subagentPromptCacheTtl` chooses the prompt cache lifetime for subagents and for other requests made outside the main conversation.

Scope is the same for both settings. They can go in any Claude Code settings file: the user file `~/.claude/settings.json`, the project file `.claude/settings.json`, the local file `.claude/settings.local.json`, or managed settings deployed by your organization.